**Test plan: signature cases for your own checkpoint verifier**

Five test cases cover the signature rules for checkpoints of Anthropic's Access Transparency transparency log, a beta Compliance API feature. A checkpoint is a signed note that commits to the log's entries, with one signature line per signing key. An ML-DSA-65 key joins the ECDSA key on February 5, 2027.

Teams that run `axt-verify`, Anthropic's verification tool, can skip this plan. The added signature asks nothing of them, since the tool checks signatures from whichever keys their release has built in. A custom verifier needs to pass cases 1 and 2 before February 5, 2027.

| # | Input | Expected result |
| --- | --- | --- |
| 1 | A checkpoint with two signature lines | The extra line is not grounds for rejection. |
| 2 | A `log_keys` entry whose `algorithm` the verifier does not support | The entry is skipped before `verifier_key` is parsed. |
| 3 | With ML-DSA-65 support, a checkpoint fetched on February 8, 2027, that has only a valid ECDSA signature | The verifier accepts it, because the date is before February 12, 2027. |
| 4 | The same input fetched on February 15, 2027 | The verifier requires the ML-DSA-65 signature too and rejects it. |
| 5 | `GET /v1/compliance/transparency_log/keys` returns a key missing from Anthropic's "Published key fingerprints" table | The key is treated as not legitimate. |

Cases 3 and 4 apply only to verifiers that support ML-DSA-65. In production, a checkpoint that fails the signature check is a verification failure, so confirm that your alert leads to a report to your Anthropic account representative or Anthropic support.